For function calling, which Claude Platform calls tool use, each tool needs a schema. With the Anthropic Python SDK's tool helpers, the tool is written as a pure Python function, and two parts of it become the input for the schema: the function signature and the docstring. The decorator that builds the schema from them is `@beta_tool`, imported from `anthropic`.

```python
import json
from anthropic import beta_tool


@beta_tool
def get_weather(location: str) -> str:
    """Get the weather for a given location.

    Args:
        location: The city and state, for example, San Francisco, CA
    Returns:
        A JSON-encoded string with the location, temperature, and weather condition.
    """
    return json.dumps({"location": location, "temperature": "68°F", "condition": "Sunny"})
```